**Choosing which code counts as a release**

Owen commits half-finished work to his default branch most evenings. He is submitting a Claude plugin for woodworking cut lists and doesn't want those commits treated as new versions.

The optional **Branch or tag** field on the **Source** step of a plugin submission to Anthropic's directory handles this. It sets what the developer portal at claude.ai/directory/manage calls the tracked branch or tag, which the directory follows for new versions. Left empty, it follows the repository's default branch, the behavior Owen wants to avoid. He can enter a separate branch that holds only finished work, or a tag. A tag stays on its commit until the developer changes the tag, so new commits elsewhere in the repository don't move it.